**Production-ready React pattern for Zoom Component View**

The production-ready React pattern in the partner-built Zoom plugin's zoom-meeting-sdk-web skill targets Component View, the embeddable form of the Zoom Meeting SDK for Web. It imports `ZoomMtgEmbedded` from `@zoom/meetingsdk/embedded`, creates the client once in `useEffect` into `clientRef`, holds the container in `useRef<HTMLDivElement>`, and tracks `isJoining` and `error` with `useState`. A `useCallback` function fetches `signature` and `sdkKey` from `/api/signature` with role 0, then awaits `init` and `join` inside try/catch/finally.

```tsx
import ZoomMtgEmbedded from '@zoom/meetingsdk/embedded';

type ZoomClient = ReturnType<typeof ZoomMtgEmbedded.createClient>;

const clientRef = useRef<ZoomClient | null>(null);
const containerRef = useRef<HTMLDivElement>(null);
const [isJoining, setIsJoining] = useState(false);
const [error, setError] = useState<string | null>(null);

useEffect(() => {
  if (!clientRef.current) {
    clientRef.current = ZoomMtgEmbedded.createClient();
  }
}, []);

// inside the useCallback join function's try block
await clientRef.current.init({
  zoomAppRoot: containerRef.current,
  language: 'en-US',
  patchJsMedia: true,
  leaveOnPageUnload: true,
});

await clientRef.current.join({
  signature,
  sdkKey,
  meetingNumber,
  password,
  userName,
});
```